# Troubleshooting: mcpdo Cannot Talk to mcpdod

These entries cover MCP Inspector v2, where the `mcpdo` command-line tool relies on a background daemon, `mcpdod`, to hold MCP connections. The link is always local, with no TCP port to check. Look for the Unix socket `mcpdod.sock` in the daemon directory on macOS and Linux. Windows uses the named pipe `\\.\pipe\mcp-conn-<hash>`, derived from that directory and guarded by the token rather than by directory permissions.

**`daemon_version_mismatch`**
The running daemon belongs to a different Inspector release. Shut it down:

```sh
mcpdo daemon stop
```

**`daemon_unverified`**
Before it transmits anything, an `mcpdo` command sends a `hello` challenge on the connection, and the daemon must show that it has the matching token. This is what denies credentials to a process posing as the daemon. A daemon from a release older than the challenge fails it, and `mcpdo daemon stop` cannot reach such a daemon. End the process directly, using Task Manager on Windows or this command elsewhere:

```sh
pkill mcpdod
```

**An error about socket path length**
Socket paths are limited to about 104 bytes on macOS and 108 on Linux. A longer path is refused up front, and the message names the variable to shorten. The directory comes from `MCP_INSPECTOR_DAEMON_DIR` first, `MCP_STORAGE_DIR` second, and `~/.mcp-inspector` otherwise.

**A token failure against a running daemon**
All requests need a bearer token, which is compared in constant time, and there is no unauthenticated route. A command with the wrong token fails loudly and does not replace the live daemon.

**A very large request is rejected**
The daemon refuses any request line larger than 1 MiB.